Ahmed writes automation for a manufacturing firm that uses Claude through Microsoft Foundry. He has a Foundry resource name and a key, and he is about to paste the key after `Authorization: Bearer`, as he saw in a command for api.anthropic.com, to read a skill revision.

The Get Skill Version request on Microsoft Foundry authenticates with an `api-key` header:

```bash
curl https://$ANTHROPIC_FOUNDRY_RESOURCE.services.ai.azure.com/anthropic/v1/skills/$SKILL_ID/versions/$VERSION \
    -H 'anthropic-version: 2026-10-21' \
    -H "api-key: $ANTHROPIC_FOUNDRY_API_KEY"
```

The resource name forms the start of the hostname, ahead of `.services.ai.azure.com`, and the path begins with `/anthropic` before `/v1/skills/$SKILL_ID/versions/$VERSION`. Ahmed exports `ANTHROPIC_FOUNDRY_RESOURCE` and `ANTHROPIC_FOUNDRY_API_KEY`, sets `SKILL_ID` to the skill's unique identifier, and sets `VERSION` to the version he wants to retrieve.